**Q: I've always figured a good enough graphic organizer can get a weak decoder through a comprehension lesson. Does Claude's differentiation skill work on that assumption?**

No. The ELA reference of Anthropic's `k12-lesson-differentiation` skill takes the opposite position. It treats decoding and reading fluency as hard prerequisites for comprehension work, and says comprehension scaffolds (supports such as organizers and annotation cues) cannot compensate for gaps in them. In its words, "A student who cannot decode the text fluently cannot be scaffolded into comprehension of it." The reference names the most common failure mode in K–5 below-level differentiation as applying comprehension scaffolds to a student whose root problem is foundational.